**The `unknown_tag_key` error**

`unknown_tag_key` is an HTTP 400 error code returned by Update Project Tags in Claude's Admin API. It means that a key in the request's `tags` map doesn't exactly match the name of any of the organization's tag keys. The comparison is against each tag key's `key` and is case-sensitive, so a name differing only in letter case is rejected. Project tags over the Admin API are in beta for eligible Claude Enterprise organizations.